`url`, `format`, and `model_map` are the three required keys under `inference.gateway` on a self-hosted Claude Managed Agents server. They take effect only with `inference.provider: gateway`, and none has a default. `url` receives the model calls. `format` is the request format the gateway accepts. `model_map` pairs every model ID that agents can name with the ID the gateway expects.

```yaml
inference:
  provider: gateway
  gateway:
    url: "https://gateway.example.com/messages"
    format: anthropic-messages
    model_map:
      "<model ID that agents name>": "<model ID at the gateway>"
```

The `gateway` provider also requires `inference.credentials.supplier`.